A buyer invited to a management meeting in a sell-side M&A process is told when and where it takes place (or the video link) and how long it runs. The invitation names the company's presenters and the buyer's expected attendees, gives the agenda and ground rules, and says which materials will be distributed: the presentation deck and data room access. It also explains how additional questions are submitted afterward. That content is specified in Step 4 of process-letter, a skill in the Investment Banking plugin that Anthropic publishes in anthropics/financial-services.